Greptile's code review agent, built on the Claude Agent SDK, decides on its own what to investigate next when it spots a calculation that looks unusual or a function that differs from similar ones in the codebase. According to Anthropic's case study, it might examine git history to understand why something changed, trace a commit back to its original pull request to read the context, or compare the code against patterns elsewhere in the repository. CEO Daksh Gupta said, "It's acting like an investigative reporter or detective."